`client-comms-log`, a skill of the Legal Clinic plugin in the Claude marketplace, logs a communication with a client. The communication can be a call, email, text, letter, in-person contact or voicemail. The log is an append-only record kept per case, and its dated entries hold the direction, medium, summary and action items. According to the listing, the skill works alongside `/client-letter`.